**Where to keep elevated credentials in Claude Tag**

Powerful credentials should be attached to private Slack channels when configuring Claude Tag. The reason is that channel membership decides who benefits from a bundle, the set of access an admin attaches to a place. In most workspaces a public channel is open for anyone to join, so each new member gains whatever access is attached. The rule about who may join ends up being the real gate, which is the risk of attaching a bundle to a public channel.